Where should retry policy and token policy live in a macOS app that uses the Zoom Meeting SDK? One recommended flow puts them in different components. State and retry policy go to the meeting coordinator, the join/start state machine that follows the macOS app, where user actions enter. The next stage, the backend signature service, owns role/token policy. At the end of the chain, the Meeting SDK reports through service delegates.

```text
macOS App -> Meeting Coordinator -> Backend Signature Service -> Meeting SDK
```

This order is the "Reference Flow" of the macOS architecture page in the partner-built Zoom plugin's Meeting SDK skill, part of anthropics/knowledge-work-plugins.